**A phased rollout limited to eligible customers**

Eligible customers are gaining access in stages, not all at once, to the Anthropic offering that pairs misuse-detection safeguards with zero data retention (ZDR). That offering is called Enterprise Frontier Safeguards, or EFS. Two conditions shape its release: it goes to customers who are eligible, and it arrives in phases. Filling in the form on the claude.com EFS page does not guarantee an organization access to the controls.